**Giving Claude Code access to an outside service**

The built-in tools in Claude Code cover file operations, search, execution, and web access, which is enough for most coding tasks. When Claude has to work with an external service, the extension to add is MCP. You connect an MCP server, and its tools become available to Claude. If a remote server drops, Claude Code reconnects to it automatically, and you can disconnect servers that you are not actively using.